When one case in a Claude eval fails for all the variants being compared, the model may not be at fault. A package that was never installed, an absent fixture or a service that cannot be reached would produce the same pattern, and the score would then describe the environment. An auditor should first determine whether the gap is an intentional obstacle or an accident. Ruling out the accidents is the check that the environment is complete and functional.